Anthropic's text watermark marks text from supported Claude models as AI-generated without inserting extra material. It adds no tokens, the units in which a model produces text, and it adds no hidden characters. An application that receives a watermarked response from the Claude API therefore has no watermark tokens or invisible watermark characters to strip out.